**Call journey data from Zoom Phone into Contact Center is one of the historical datasets, right? So it's under `analytics/dataset/historical`?**

No, it is a log endpoint. In the Reports V2 (CX Analytics) tag of the Zoom Contact Center API, as inventoried by the partner-built Zoom plugin in `anthropics/knowledge-work-plugins`, two endpoints use the `log` segment instead of `dataset`:

```
GET /contact_center/analytics/log/historical/journey
GET /contact_center/analytics/log/historical/engagement
```

The `journey` endpoint lists historical Zoom Phone to Contact Center call journey data, and its operation ID is `ListhistoricalZoomphonetozcccalljourneydata`. The `engagement` endpoint lists historical engagement log data under the operation ID `Listhistoricalengagementlogs`. Engagement also has a separate dataset endpoint, `/contact_center/analytics/dataset/historical/engagement`, but none of the eight datasets is named `journey`.